**What to prepare before measuring a Claude prompt**

Before running evaluations or measuring how a prompt performs, a developer needs two things: a clear goal saying what the prompt is supposed to return, and test data to send through it. Setting the goal and generating the test inputs are the opening steps of a custom prompt evaluation workflow, as taught in Claude Academy's "Claude with Amazon Bedrock" course. Running the evaluations against Claude and measuring the results come after these two steps.